**The Zapier Connector for Claude: Actions and Automations**

Zapier appears in the Claude marketplace at claude.com/marketplace/plugins/zapier-connector as a connector, a link between Claude and other software. Its listing says that it connects Claude to 10k+ apps and names three uses: taking one-off actions from chat, building automations that run on their own, and managing app connections in one place.

The second use depends on the Zap, which is Zapier's name for an automation. According to the listing, a Zap uses one of three kinds of starting point: an event trigger, a schedule, or a webhook. A Zap is not tied to the conversation that produced it, and it keeps running after the chat ends.

Building a Zap starts with a description. The user states in plain words what should happen, and Claude builds the automation, tests it, and turns it on when the user approves. The step of switching it on therefore follows the user's approval.

A trigger is the event that sets an automation going. The triggers that the listing names include:

- Facebook Lead Ads
- the form tools Typeform, Jotform and Google Forms
- Shopify orders and Stripe payments
- Calendly bookings
- new Google Sheets rows
- Gmail or Outlook email
- webhooks

One of the listing's own illustrations joins a trigger to two results: a form submission adds a row to Google Sheets and emails the user's team.